**Q: Our CI uses the Claude Code GitHub Action with `-p`. Will our Team plan's monthly API credits pay for those runs?**

They won't. A run started by the Claude Code GitHub Action counts as Claude Code usage, and the monthly API credits for Max, Ultra, and Team plans don't cover it. Passing `-p` makes no difference. Runs started by an IDE extension or by the Claude desktop app are treated the same way.

The covered case is narrower: you run `claude -p` or the Claude Agent SDK yourself, with an API key from the Claude Console organization linked to your plan. That gets billed as Agent SDK usage, which the credits include.